**`UserPromptExpansion` in practice (Claude Code)**

The `UserPromptExpansion` hook in Claude Code runs as a user-typed command expands into a prompt, and it can either block the command or add context. For blocking, a hook that matches `deploy` can refuse `/deploy` unless an approval file is present. For context, a hook that matches a review skill can append the team's review checklist through `additionalContext`, a string added to Claude's context alongside the expanded prompt.